A message to an executive should rest on data and end within 2-3 paragraphs, since shorter is better for that reader. A reply to an escalation has no fixed cap: thoroughness sets its length, and headers keep it organized. Both rules come from the length guidelines in the `/draft-response` skill, part of the customer-support plugin that Anthropic publishes in its knowledge-work-plugins repository on GitHub.